**`skipWebFetchPreflight`**

`skipWebFetchPreflight` is a configuration key of Claude Desktop on third-party (3P) that requires version 1.37937.0 or later. It concerns the domain check in Code sessions: before fetching, Claude Code's Web Fetch tool asks `api.anthropic.com` whether the domain is on Anthropic's blocklist, and refuses the fetch if the lookup cannot complete. Set the key to `true` if your devices cannot reach `api.anthropic.com`, or if you do not want fetched hostnames sent there. Tasks do not perform this lookup.

```json
"skipWebFetchPreflight": true
```